**Remapping scroll keys for the band above the prompt**

Scrolling the strip where mods draw controls above Claude Code's prompt uses Up, Down, PageUp, PageDown, Home and End by default. Those keys borrow the actions written for mod panes, the range from `pane:scrollUp` through `pane:bottom`. A different scroll key for the band therefore pairs a `pane:` action name with the `AbovePrompt` context. This block in `~/.claude/keybindings.json` makes `e` run the action that End runs by default:

```json
{
  "bindings": [
    { "context": "AbovePrompt", "bindings": { "e": "pane:bottom" } }
  ]
}
```